Finding exactly which chain is out of sync is easy when each chain's native token balance is compared on its own, and hard when the balances are summed first. A wallet whose ETH on Ethereum agrees with DeBank while its ETH on Arbitrum differs would, after aggregation, show one misleading delta with the correct match hidden inside it. This reasoning is why `tres-asset-balance-validation`, a skill of the TRES Finance plugin for Claude Code, compares TRES and DeBank native balances per chain.